**Q: New to this. What am I looking at when `claude agents` opens?**

That's Claude Code's agent view, a research preview screen for your background sessions, and it reads from top to bottom. A line at the top counts how many sessions are awaiting input, working, and completed. Below it, the sessions are grouped by state under Needs input, Working, and Completed.

Every session gets one row, which shows its name, its latest status or the question it's asking, and a time. At the bottom you'll find an input for describing a new task and a row of keyboard hints. The table fills in as sessions start. Because the feature is in research preview, the layout and shortcuts may change.